**Marking `requestState` as used**

The used mark on `requestState` keeps an upload tool on a remote MCP server from running twice when that would be unsafe. On Claude's second call under the experimental `io.modelcontextprotocol/files` extension, the server sets the mark in one atomic write to storage that all its instances share, and keeps it until `requestState` expires. If another call used it first, the server returns JSON-RPC error `-32602`. When the string holds sealed contents, the mark goes on a random ID sealed inside them, because another string can decode to the same contents.